**Dividing work between Zoom Scribe and your own pipeline**

Summarization, QA scoring, classification and sentiment analysis of Zoom audio transcripts belong in a downstream pipeline that the developer builds. The transcript itself is what Zoom's `scribe` service should generate. A team scoring support calls, for instance, would get transcripts from `scribe` and compute the scores in its own code. Blog wording by itself is no basis for assuming that undocumented real-time or analytics endpoints exist. This division of labor is the implementation rule of the Scribe skill, found in the partner-built Zoom plugin for Claude in anthropics/knowledge-work-plugins.